On Friday evening the encryption key behind a conference-agenda builder was refused, and an engineer re-enabled it within the hour. Nobody used the app until Monday. The incident ticket, set to close on an all-clear from Anthropic, is still open.

That all-clear is `external_key.recovered`, an organization webhook event (beta, Claude API). It follows `external_key.failed` once the customer-managed encryption key works again when Anthropic uses it. With about one Messages API request a minute in each workspace that uses the key, it usually arrives about 30 minutes after the key works again, and lighter traffic stretches that time.

If no request uses the key within about a day of the last refusal, Anthropic stops waiting for a success, and the event might never come. The engineer should close the ticket from direct checks: validate the key with `POST /v1/organizations/external_keys/{external_key_id}/validate` and test each workspace.